**Q: First time trying the MyBills AI plugin in Claude. I've got my electricity bill sitting on the table. What do I actually type to get started?**

You have two ways to begin. One is to type the bill type or the company, such as Electricity, Water, Gas or Airtel Postpaid; for your bill, "Electricity" works. The other is to attach a photo or PDF of the bill itself. Next, pick your company from the numbered list, then send the number printed on your bill. With the company and that number, MyBills AI fetches the bill from the company and shows you the amount, the due date and the name on the bill.